A release engineer named Marguerite publishes a Claude Code plugin as a packaged download on an artifact server that requires a login. She lists the plugin directly in a settings file and needs the download to carry credentials.

Her listing is an inline marketplace: an `extraKnownMarketplaces` entry of type `settings` with a `plugins` array. For a plugin there with an `archive` source, Claude Code can authenticate the download. On the plugin's entry, Marguerite sets `headers` for fixed values, or `headersHelper` for a command that prints short-lived ones. Both fields require Claude Code v2.1.238 or later.

Where the entry lives matters. If it is in project, local or `--add-dir` settings, Claude Code removes request-routing and client-identity headers, such as `Host`, from the ones she sets. A download that depends on a custom `Host` header would lose it in those files.